Following a merger, two event-ticketing companies want their Claude-powered support bots to share one encryption key, and a developer searches for the setting that swaps the key on an existing workspace. No such setting exists.

Once customer-managed encryption keys (CMEK) are in use, a workspace or organization can't switch to a different key or go back to having none. What the developer can do depends on the product.

On Claude Platform, create a new workspace with the other key, or with no key at all, and move the bot's traffic to it. Attaching a key there is also permanent and locks the new workspace's data retention setting. On Claude Enterprise, there is no way to change keys or stop using CMEK within the organization. Rotating the key material within the same key remains possible in the customer's key management service (KMS).